**Q: I'm rolling out Claude Desktop on 3P for the first time. Where do the settings actually go? Is an MDM tool required?**

An MDM tool is one option out of three. Claude Desktop on 3P (the third-party deployment of the desktop app) is controlled by managed-configuration keys such as `inferenceProvider`. By default, you can deliver a key in any of these ways:

1. Set it in an MDM (mobile device management) profile.
2. Set it in the local configuration file.
3. Return it from a bootstrap server.

There is one exception: an individual key's entry in the configuration reference can carry a label that says otherwise. Check the entry for each key before you decide how to deliver it.